`result: "interrupted"` records that a `user.interrupt` event reached a Claude Managed Agents (beta) session while an outcome, a rubric-graded task, was active. The value comes on `span.outcome_evaluation_end`, and it is emitted even if the grader had not begun evaluating; `outcome_evaluation_start_id` is then an empty string. One case is excluded: an interrupt sent while the session is paused at its session budget is accepted and ignored, and the outcome stays active.